A maker of meeting-minutes software for city councils runs on AWS today and expects to move to its own OpenID Connect provider later. Councils are to pay for their Claude usage themselves, and the lead developer asks whether the hosting choice limits how the servers prove who they are.

In Linked billing, a beta feature on the Claude API, the back end identifies itself through Workload Identity Federation. It presents short-lived tokens signed by the developer's own issuer, such as AWS, Google Cloud, or Kubernetes. A provider that isn't among the listed identity providers still works, because any OpenID Connect provider can be registered as a federation issuer.

For now, an admin selects AWS as the **Identity provider** on the app's **Client authentication** tab in the Claude Console. An issuer is added from the same tab: click **Register a new issuer**, fill it in, and click **Register**.